**I'm SSH'd into a remote dev server and Claude Code wants me to log in through a browser. The browser isn't opening on my laptop, where I can actually see it. How do I get past this?**

Press `c` at the Claude Code login prompt. That copies the auth URL, the address of the sign-in page. Open that URL in a browser on your local machine, and then paste the code it gives you back into the terminal where Claude Code is waiting.

The same three steps work outside SSH too, any time the login opens a browser on the wrong machine: press `c` to copy the URL, open it locally, and paste the code back.